**Q: I'm about to run the single-agent-loop-kit baseline and our evals have gaps. What will Claude need from me before it writes any tests?**

Two things, which Anthropic's kit has Claude request in one message before writing any task or runner, then wait for your reply. The first is a way to run the system on a test request without touching production: the entry point to call, plus test accounts, a sandbox or stand-ins for anything that reads or writes real customer data. The second is real requests: ten to twenty transcripts, tickets or logged requests, or, if none can be shared, the most common requests for each subagent. Your answers go under "Evals" in `PLAN.md`, including what makes the entry point safe and who said so, because a later session needs them.